**Unwritten assumptions in a nonprofit's logic model**

Programs tend to fall apart at the links between the boxes of a logic model, not in the boxes themselves, which are usually easy to fill in. Each link carries assumptions that a team seldom puts in writing. Staff who can describe their activities but have never drawn the reasons those activities work can ask Claude in chat for an interactive theory of change, a causal chain with clickable arrows. Working through those arrows often gives the assumptions their first plain statement.